**I copied a long string starting with `MT` from the Developer Portal. That looks like a bot token, right?**

That matches. According to the `/discord:configure` skill in the Discord plugin for Claude Code, Discord bot tokens are long, base64-like strings that typically start with `MT` or `Nz`. The word "typically" is the skill's own, so the prefix is a usual pattern and not a guarantee.

Tokens are generated in the Discord Developer Portal under Bot → Reset Token, and each one is shown only once, so copy it when it appears. You then hand it to the plugin with `/discord:configure <token>`, which saves it as `DISCORD_BOT_TOKEN`.